**Q: I assumed credentials get attached to the agent in Claude Managed Agents, which would mean one agent per user. Is that really the design?**

That assumption is mistaken. In Claude Managed Agents (beta), a vault holds the third-party credentials associated with an end user, and the reference to that vault is a per-session parameter. You supply it when you create the session.

This splits the two concerns across two resources. Your product is managed at the granularity of the `agent` resource, and your users are managed at the granularity of the `session` resource. If Alice and Bob both use your product, their sessions can share the same agent while each session references that person's own vault.